**Does the effective spend limits response come back as a plain array?**

*My script treats the result of `GET /v1/organizations/spend_limits/effective` as a list and loops over it, and it breaks. Isn't it a list?*

It is a JSON object, not a bare array. A successful (HTTP 200) response from the Claude API's List Effective Spend Limits endpoint has two top-level fields. `data` is the array of spend summary rows, one per member and period for which the member resolves a spend limit, so that is what your loop should iterate over. `next_page` is a string or null: it is the opaque cursor that you send back as the `page` query parameter to fetch the next page. This beta endpoint supports Claude Enterprise organizations only, not Claude Console organizations.